**The `ip_ranges` body parameter**

`ip_ranges` is an array of strings sent to the Claude API's beta Replace IP Allowlist endpoint, `POST /v1/organizations/ip_allowlist`. It holds every range the organization's allowlist should contain. Each element is an IPv4 or IPv6 range in CIDR notation, or a single address.

```json
"ip_ranges": [
  "192.0.2.0/24",
  "2001:db8::/48"
]
```

The response gives each range back in normalized form, so `10.0.0.5/24` returns as `10.0.0.0/24`. If two elements are the same network, the request fails with HTTP 400 and the code `ip_allowlist_duplicate_range`.